FastMCP's SkillsProvider was named in SEP-2640, the Model Context Protocol (MCP) Skills Extension proposal created 2026-04-23, as a widely used implementation that diverged from the extension. It differed in three areas: URI structure, discovery (a per-skill `_manifest` versus a central index) and metadata mapping. SEP-2640 stated that existing implementations using other `skill://` URI structures need to adjust in order to conform, and it described those changes as mechanical rather than semantic.